**Q: We configured a `modelPricing` table. How can I confirm from the Python Agent SDK that cost estimates used it and not list prices?**

Read `costBasis` on the `ModelUsage` entry, the per-model value inside `ResultMessage.model_usage`. It names the price table that priced that model's latest request: `list` for list price, `managed` for a `modelPricing` table, or `unknown` when neither matched the model ID. You are looking for `managed`.

The key describes the latest request for that model, and it requires Claude Code v2.1.246 or later. It isn't always present and isn't declared on the `ModelUsage` TypedDict, so use `.get()`:

```python
def pricing(message):  # message is a ResultMessage
    for model, stats in (message.model_usage or {}).items():
        print(model, stats.get("costBasis"), stats["costUSD"])
```